**A morning digest widget that keeps running after uninstalling**

Uninstalling Claude, signing out, or taking a widget off the Android home screen won't end the recurring job behind something like a morning digest. That job is a scheduled task, created by Claude in the chat, and every run uses part of the usage limits. It ends when deleted under Scheduled, or usually when the widget is deleted inside the app. From such a task Claude is instructed not to send messages or email; saving a Gmail draft or displaying text on the widget is possible. This covers custom widgets in Claude for Android (beta; Pro, Max, and Ultra plans).